**Q: I want the reply to appear bit by bit, like a chat app, while going through Google Cloud in Python. How?**

That is streaming, and `AnthropicGoogleCloud` supports it. This is the Anthropic Python SDK client for Claude Models on Google Cloud (Anthropic managed). Open `client.messages.stream(...)` in a `with` block, then loop over `stream.text_stream`, which yields the text piece by piece:

```python
from anthropic import AnthropicGoogleCloud

client = AnthropicGoogleCloud(
    project="your-gcp-project",
    location="us-central1",
    workspace_id="wrkspc_...",
)

with client.messages.stream(
    model="claude-haiku-5-5",
    max_tokens=1024,
    messages=[{"role": "user", "content": "Hello!"}],
) as stream:
    for text in stream.text_stream:
        print(text, end="", flush=True)
```

Printing with `end=""` joins the pieces without added line breaks, and `flush=True` shows each one right away.